"I approved it by name, and I also approved everything, so why won't it connect?" asked Ngozi, a data analyst whose Claude Code session kept skipping the `github` server defined in her project's `.mcp.json`. Her loaded settings added up to this:

```json
{
  "enableAllProjectMcpServers": true,
  "enabledMcpjsonServers": ["github"],
  "disabledMcpjsonServers": ["github"]
}
```

The last key explains the symptom. In Claude Code, a rejection through `disabledMcpjsonServers` takes precedence over both approval settings: `enabledMcpjsonServers`, which approves project MCP servers by name, and `enableAllProjectMcpServers`, which approves all of them. A server on the disabled list stays rejected whichever way it is also approved.

The rejection counts from any settings file the session loads. Ngozi should check each of hers, including `.claude/settings.local.json`, where Claude Code records a rejection made in the approval dialog.